Concurrency from the programming language is what lets a summary be written while a Claude conversation moves on. With the Anthropic Python SDK, create a `ThreadPoolExecutor(max_workers=1)`, store `sent = len(history)`, and hand `client.beta.messages.create` to `executor.submit`. Pass `messages=history.copy()` so the call works on a copy, along with `betas=["compact-2026-09-04"]` and `compaction={"type": "summarize"}`, on a supported model such as `claude-opus-5-6`. The program does not wait for the result and begins its next turn. An ordinary Messages API call launched this way is a background compaction request, in beta on Claude Platform.